**Zoom Data Requests scopes**

Data Requests is a group of Zoom Account endpoints that the granular OAuth scopes reference in the partner-built Zoom plugin (Anthropic's knowledge-work-plugins repository) lists only with `:admin` scopes. No `:master` variant is given for any of them. Within the group, `data_request:write:request:admin` is for creating a data export or deletion request, `data_request:delete:request:admin` is for cancelling a data deletion request, and `data_request:read:history:admin` is for listing data request history.